Midway through a week of customer interviews, a startup founder wants to know who has finished and what they said about pricing. Some invited customers have not taken part yet, and she would rather not wait for all of them.

She does not have to wait, because a host using Tracy AI Interviewer, Qode's AI interviewer in the Claude marketplace, can ask for results at any time. For each participant, the founder sees whether they completed the interview. She can also read a summary of their answers against the fields she chose. Fields are the items each result should report, which Tracy AI Interviewer suggests during setup along with a title and questions. If one of her fields concerns pricing, each summary reports the customer's answers against it.